**A rejected move to a shared identity platform**

Pointing a federation issuer at a well-known shared platform can be refused by the Claude API. The refusal applies for as long as some live rule under the issuer would leave tenant identity unconstrained. Federation issuers are registered external OIDC identity providers, and each one stores the URL that must match the `iss` claim of incoming JWTs. The field subject to this check is `issuer_url`, sent in the body of Update Federation Issuer (`POST /v1/organizations/federation_issuers/{federation_issuer_id}`).